**`next_page` and `page` on List Plugins**

List Plugins (`GET /v1/organizations/plugins`), a Claude API endpoint for Claude Enterprise organizations without HIPAA readiness enabled, returns `data`, an array of Plugins, and `next_page`, a string or null. The `next_page` token goes into the `page` query parameter (maximum length 2048) of the following request. While `next_page` is set, a page may hold fewer Plugins than the `limit` page size, even none, so a client keeps following the token until it is null.

```bash
curl 'https://api.anthropic.com/v1/organizations/plugins?page=page_MjAyNi0wOS0xNlQxNDowNTowOVo' \
    -H 'anthropic-version: 2026-10-21' \
    -H "Authorization: Bearer $ANTHROPIC_API_KEY"
```